**Q: When the content-strategy skill in Anthropic's Small Business plugin names my best and worst sellers, where should those numbers come from?**

Shopify is the skill's preferred place for them. Its reference file in the anthropics/knowledge-work-plugins repository calls Shopify "the best source for anything the brief says about specific products." From Shopify the skill pulls revenue and units per SKU, meaning sales figures for each individual product in the catalogue. Those figures identify the top performers and the slow movers, and the skill describes that picture as the spine of the sales brief it writes for the owner.